**Glossary: the credentials and parts of Workload Identity Federation for the Claude API**

*Workload Identity Federation (WIF).* A way for a workload to authenticate to the Claude API with an identity token issued by the developer's own identity provider. The token is short-lived.

*JWT-SVID.* The identity a SPIFFE workload presents. SPIFFE is the CNCF standard for issuing identity to workloads, and SPIRE is its open-source reference implementation. A JWT-SVID is an ordinary signed JSON Web Token whose `sub` claim holds the workload's SPIFFE ID, a URI shaped like `spiffe://<trust-domain>/<path>`. Anthropic also requires the `iss` and `iat` claims, which the JWT-SVID spec does not mandate, so the SPIFFE implementation must be configured to populate both.

*Projected service account token.* The identity a workload presents from a self-managed Kubernetes cluster. It is native to the cluster.

*Service application identity.* The identity used when Okta is the provider. Okta is a supported WIF identity provider on Claude Platform, and what it federates to the Claude API is the identity of an Okta service application.

*Federation issuer and federation rule.* In a SPIRE setup, the URL of the SPIRE OIDC Discovery Provider is registered as the federation issuer, and a federation rule matches the workload's SPIFFE ID. Each SPIRE trust domain has its own signing keys and is registered as a separate issuer.

*WIF reference.* The specification for four parts of the feature: its environment variables, its validation rules, its profile configuration, and its errors. `ANTHROPIC_FEDERATION_RULE_ID` and `ANTHROPIC_IDENTITY_TOKEN_FILE` are two variables that appear in a SPIFFE integration.